**Q: What order does Claude Code load files in `managed-settings.d/`? Also, my `security.json.bak` seems to do nothing.**

Claude Code starts with `managed-settings.json`. It then merges each `*.json` file from the `managed-settings.d/` directory, which sits next to it, in alphabetical order. Because the filename sets the order, numeric prefixes are the way to control it:

```text
managed-settings.json
managed-settings.d/10-telemetry.json
managed-settings.d/20-security.json
```

Here the telemetry file merges after the main file, and the security file merges last.

Your `.bak` file has no effect because Claude Code skips anything in that directory whose name doesn't end in `.json`. Hidden files are skipped as well. If you want that policy applied, rename it to something visible with a `.json` ending, such as `20-security.json`.